**`inference_geo` is nested in Managed Agents**

`inference_geo` has a different position in each of two Claude APIs. On the Messages API it is a top-level request parameter. In Claude Managed Agents it always goes inside the `model` object and never at the top level, even though the agent object is otherwise flat, with `name`, `model`, `system` and `tools` as top-level fields. The correct placement for an agent:

```json
{
  "name": "Data assistant",
  "model": {"id": "claude-opus-5-6", "inference_geo": "us"}
}
```